Before a planning meeting, Amara, an architect at a healthcare scheduling startup, needs to know how her team's login handling compares with what the rest of the industry recommends, and how much work closing any gap would take.

The command-development skill in Anthropic's plugin-dev plugin for Claude Code includes an example slash command for this, `/research`, stored at `.claude/commands/research.md`:

```markdown
---
description: Research best practices for topic
argument-hint: [topic]
model: sonnet
---

Research best practices for: $ARGUMENTS
```

`$ARGUMENTS` takes the topic typed after the command. The rest of the body tells Claude to cover four areas: the current state (how the project handles this now), industry standards, a comparison of the project's approach with those standards, and recommendations with concrete action items and priority and effort estimates. Amara's question matches one of the example invocations:

```
> /research API authentication patterns
```